**Contextual retrieval sounds like a free accuracy boost. Any catch?**

It is not free. Contextual retrieval works by sending each chunk, together with its source document, to Claude so that Claude can write a snippet situating the chunk before it is indexed. Those are additional API calls, so the technique adds both processing time and cost to your RAG (retrieval-augmented generation) pipeline. What you get in return can be a significant improvement in retrieval accuracy for complex documents where context matters, such as reports whose sections refer to one another. Weigh the extra calls against how much your chunks depend on the rest of their documents.